Rigid AI solutions force companies into predefined patterns, Anthropic argues in one of its customer stories, whereas Claude's flexibility allows something different: custom workflows shaped to a particular legal practice or to a client's requirements. The people building those workflows are the users of Legora, a European company that makes AI-powered legal technology and uses Claude throughout its platform.